**Connect token for an added Docker Compose host**

A connect token named for the host is required on each Docker Compose host added to a Claude Enterprise MCP tunnel. Request it from an Owner, meaning an Owner or Primary Owner. Run this from the deployment directory to write it to `data/connect-token` with mode `0400` and owner and group `65532`:

```bash
(
  sudo -v && printf 'Connect token: ' && read -rs TOKEN; echo
  [ -n "$TOKEN" ] && printf %s "$TOKEN" |
    sudo install -m 0400 -o 65532 -g 65532 /dev/stdin data/connect-token &&
    sudo ls -l data/connect-token
)
```

The listing it prints should show the current time and a size above zero.